**`browser.tool_result()` in a manual loop**

`tool_result(tool_use)` on a browser toolset driver answers one browser call when you use `client.beta.messages.create()` in the Anthropic Python SDK instead of the tool runner. Pass the driver instance (`browser`) in `tools`; `message` below is the reply. Refusals and failures return as `is_error` results. After one, skip the turn's remaining browser actions but still supply a result for each:

```py
from anthropic.types.beta import BetaToolResultBlockParam

uses = [b for b in message.content if b.type == "tool_use" and b.toolset_name == browser.toolset_name]
results: list[BetaToolResultBlockParam] = []
for use in uses:
    if results and results[-1].get("is_error"):
        results.append({
            "type": "tool_result", "tool_use_id": use.id, "toolset_name": use.toolset_name, "is_error": True,
            "content": "Not executed: an earlier action in this turn failed.",
        })
    else:
        results.append(browser.tool_result(use))
```